An elevator maintenance firm wants an internal page that shows where Claude's configurations are attached in Slack. Since the firm's Claude organization has restricted changes, the developer doubts that even lookups will work.

They normally do. The Claude Tag API (beta, Claude Enterprise organizations only) doesn't apply the restricted-changes checks to reads of Claude Tag Bundles, the sets of instructions and access attached to Slack channels or workspaces. This Python call reads one Bundle target, the record of one such attachment:

```python
client = anthropic.Anthropic()

target = client.beta.organization.claude_tag.bundles.targets.retrieve(
    "btgt_011CZkZpBv9yQd6wKhAr8MnU1CZkZwPd5fSj8tMxUr3ZcH",
    bundle_id="capp_011CZkZjLP1cWxj5EtMmdgbq",
)

print(target.type)
```

One exception needs handling. An organization that uses a customer-managed encryption key (CMEK) can get a `403` with no `error_code` on any request, reads included, so the error path must not assume that the field is present.